**Q: We run a recurring Zoom series and need to cancel just one session, ideally with an email going out. Can the delete call do that?**

It can, using two optional query parameters that the `deleteMeeting` function in the partner-built Zoom plugin's meeting-lifecycle example adds to the DELETE request. `occurrence_id` cancels a single occurrence of a recurring meeting, and `schedule_for_reminder` sends a cancellation email. The function builds them from its `options` argument:

```javascript
if (options.occurrenceId) {
  params.append('occurrence_id', options.occurrenceId);
}

if (options.scheduleForReminder !== undefined) {
  params.append('schedule_for_reminder', options.scheduleForReminder);
}
```

The option keys are camelCase (`occurrenceId`, `scheduleForReminder`), while the parameters sent to Zoom are snake_case. With neither option supplied, the URL is simply `https://api.zoom.us/v2/meetings/${meetingId}` with no query string.